Seven steps take a Zoom Virtual Agent integration from setup to teardown. Work opens with provisioning the bot flow and campaign/entry configuration and embedding the SDK snippet with its runtime config. Once the SDK is ready, callbacks are registered, the engagement is started or shown, and the app reacts to events, with mobile wrappers also forwarding bridge events. Ending the session and detaching handlers comes last. This sequence comes from the virtual-agent skill in the partner-built Zoom plugin for Claude.